# Questions about exit codes in shell spawn-runner hooks

These answers cover the `spawn-runner` hook that starts on-demand runners in Claude Code self-hosted environments, which are in public beta on Team and Enterprise plans.

**Why did one failed `curl` block a session?**
With `set -e`, the hook returns the failing command's own status, and a status of 2 or higher blocks the session on the first failure. `curl --fail` gives `22` on an HTTP error, and an uninstalled command gives `127`. A new user message, or an Owner's **Retry** in the environment's **Activity** tab, releases the session.

**What prevents that, and can cleanup run too?**
An `EXIT` trap maps such failures to the retryable exit 1. A second `trap ... EXIT` would replace it, so cleanup shares the same trap, directly after `rc=$?;`, with each command ending in `|| true;`:

```bash
set -e
PERMANENT=; permanent() { printf '%s\n' "$*" >&2; PERMANENT=1; exit 2; }
trap 'rc=$?; your-cleanup-command || true; [ "$rc" -eq 0 ] || [ -n "${PERMANENT:-}" ] || exit 1' EXIT
```

The cleanup runs whether the hook succeeds or fails, and a cleanup error does not set the exit status.

**Why does my `exit 2` now come out as 1?**
The trap converts it. Report unfixable errors through `permanent` with a reason, called in the main shell and outside `$( )`, `( )` and pipes.

**Why does the hook stop at a lookup that finds nothing?**
Adding `set -e` halts the hook at any non-zero command. Make the lookup the condition of an `if` when its result matters, or append `|| true` when it does not.

**Can the submit command take `|| true` as well?**
No. The hook would exit 0 after a refusal, for example over quota, and the session would wait for a runner that was never started.